**Review of a draft rollout plan for a Claude for Government tenant**

A tenant administrator drafted this plan for the Claude for Government tenant setup wizard. Review comments follow each item.

> 1. The Welcome step shows our tenant name misspelled. Fix it in the portal after launch.

This will not work. The Welcome step only displays what Anthropic has set up, and the tenant name is not editable anywhere in the portal. Contact Anthropic about the error before going any further in the wizard.

> 2. Add the routing rule, then create an organization.

Reverse the order. No one can be routed until the tenant has at least one organization. Check the Organizations step first: an organization that Anthropic already created is listed there, and you can move on. Otherwise, fill in the **Add organization** form.

> 3. If the Seats and spend caps step says there are no seats to distribute, continue, and treat seats as done.

Continuing is correct, but seats are not done. In that situation, members cannot use Claude until their organization has a seat tier of its own. Seat tiers set each person's spend limits. Add a follow-up task for every organization.

> 4. Set up routing.

Spell this out. A routing rule decides which organization a person lands in at sign-in. On the Routing step, set the **If** field to **Anyone with email domain** and select the domain in the second field. Select the organization under **Then place in**, and finish by clicking **Add rule**.